**The 20-property limit and value types for Claude Code plugin analytics**

Twenty properties is the most that one analytics entry from a Claude Code plugin may hold, whether it goes through `log` or `mark` on `$.telemetry`. Each value is limited to three kinds: a boolean, a finite number, or a Choice, meaning a string supplied with the list it was picked from. Names of events and features, and any `reason`, take snake_case form. Violations are rejected ahead of queuing, so no free-form text gets into a row. The built-in `telemetry` mod enforces these limits.